After the user grants authorization, the browser returns to the MCP client's callback carrying an authorization code, but the client does not exchange the code yet. First comes a check against the issuer that the client recorded before opening the browser, following RFC 9207. Only then does the token request go out in the 2026-07-28 Model Context Protocol flow for HTTP-based transports. The value being checked is the redirect's `iss` parameter, which MCP authorization servers SHOULD include.